Opening pages on a website and calling an API that needs no credential are set up separately in Claude Tag, the Slack product for Team and Enterprise plans. For site pages in an Anthropic-hosted environment, go to the **Slack** page or to a workspace's or channel's page, select the **Advanced** tab, and use **Environment**. For the credential-free API, open the page of a bundle (a named set of access and instructions added to several places), look under **What's in it**, and choose **Add > Domain**. Both start from `claude.ai/admin-settings/claude-tag`.